**Aren't all Claude API keys basically the same string with the same powers? A teammate insists there are different kinds.**

Your teammate is right. Claude Platform has three types of Developer API key, the secret that you create in the Claude Console to call Claude: personal keys, service account keys, and workspace keys, which are legacy. The type settles three things: who the key acts as, where it works, and when it stops working. You get a type through the **Linked account** setting at creation. Picking yourself gives a personal key, picking a service account gives a service account key, and **Not linked** gives a workspace key. For a new integration, use a personal or service account key.